# Porting note: one workflow-enabled agent across SDKs, platforms and models

A team that uses Claude Managed Agents from several codebases has three things to line up before an agent can use dynamic workflows, the feature that lets it write programs for running many agents and start runs of them.

**1. The setting names.** The `workflows` setting in the agent's `multiagent` block turns the feature on or off. Its `predefined_agents` list names the predefined agents that a run can use. Spelling depends on the SDK language:

- C# and Go capitalize all three names: `Multiagent`, `Workflows`, `PredefinedAgents`.
- Java and PHP differ only in the list, which they call `predefinedAgents`.

**2. The platform.** Workflow runs are available on the Claude API, Claude Platform on AWS, and Claude Models on Google Cloud (Anthropic managed). The status is beta on each of them, and the beta header is `managed-agents-2026-04-01`.

**3. The model.** Suppose one service uses Opus, another Sonnet, and a third Haiku. Each ID needs to be one that workflow runs support.

- The Opus service can use `claude-opus-5-6`, `claude-opus-5-5`, `claude-opus-5`, `claude-opus-4-8`, `claude-opus-4-7`, `claude-opus-4-6`, or `claude-opus-4-5-20251101`.
- The Sonnet service has four options: `claude-sonnet-5-6`, `claude-sonnet-5-5`, `claude-sonnet-5`, and `claude-sonnet-4-6`.
- The Haiku service chooses between `claude-haiku-5-5` and `claude-haiku-4-5-20251001`.

Several Fable and Mythos models are supported as well.